**The `_meta` field and per-request context in MCP**

The `_meta` field of a Model Context Protocol (MCP) request carries the context a server needs, such as capabilities, protocol version and client identity. In specification 2026-07-28, every request supplies this metadata in `_meta`. MCP servers MUST NOT rely on prior requests over the same connection to establish that context. A server therefore reads these values from the request it is currently processing, regardless of what an earlier request on that connection declared.